Sofia's chat bot announces renames of the buckets her company has connected to Claude. Colleagues complain about messages saying "archive" was renamed to "archive".

The bot reads `org_external_storage_updated` from the Claude API's Compliance API feed (`GET /v1/compliance/activities`). That activity covers updates to External Storage, a bucket the organization owns and has registered. Its optional `updates` array lists the fields the update set, including any set to the value they already had, so an entry does not prove a change.

Each entry has a `type` of `"display_name"` or `"unspecified"`. Its `current_value` is absent when the field has no value after the update, and `previous_value` is absent when it had none before. In Python, where `activity` is one parsed JSON item, she compares the two:

```python
changed = [
    u for u in activity.get("updates", [])
    if u.get("current_value") != u.get("previous_value")
]
```